Teams ready to put people and AI agents to work together can choose between two routes in Claude Academy's "Building effective human-agent teams" collection. A group that wants to hand tasks to an agent in its Slack channel follows the route built around Claude Tag. A developer who prefers to create a multiplayer agent through APIs takes the other route, which leads to Claude Managed Agents.